**1P or 3P decides which domains the Office add-ins need**

Before opening network access for Claude's Office add-ins, an IT team has to know how its organization reaches Claude. Direct use of the Anthropic API (1P) calls for one set of domains, while use of a third-party platform (3P) calls for a different set. In either case, the add-in must be able to reach certain specific domains. That list of required domains is the network allowlist of Claude for M365.